`CLAUDE_CODE_OVERLOADED_RETRY_BASE_DELAY_MS` sets the starting delay of the backoff that Claude Code applies between retries of a request the API rejects with a `529` overloaded error. The default is 500 milliseconds. Raising it spreads the retries over a longer window when the API is at capacity. The value must be whole milliseconds from 500 to 32000, written in plain digits; Claude Code treats any other value as unset. The variable requires Claude Code v2.1.292 or later.

```bash
export CLAUDE_CODE_OVERLOADED_RETRY_BASE_DELAY_MS="2000"
claude
```